The `input_transformations` join is the analysis step in Arm 2 of the three-arm protocol, where an unchanged harness runs with `drop_block` on a Claude model with preserved thinking, such as Claude Fable 5.2. Under `drop_block`, the Claude API discards `thinking` blocks invalidated by history edits, and each response's `input_transformations` entries point to them. Matching those entries to per-conversation eval scores and token usage shows whether conversations that lost reasoning scored worse or consumed more tokens, and how large the difference was.